On a new hire's first morning, a help desk technician watches the laptop reach `downloads.claude.ai` and then `github.com` moments after the terminal assistant opens. The company's central server shows no trace of either request.

Claude Code fetches plugin marketplaces, the catalogs that list plugins, directly from each developer's machine and not through Claude apps gateway. The first time a developer starts an interactive terminal session, Claude Code registers the official marketplace, `claude-plugins-official`. It downloads the catalog from `downloads.claude.ai`, and if that fails, it clones the catalog from `github.com`. The sequence the technician saw fits a failed download followed by the fallback clone. To let the registration succeed, the developer's machine needs to reach one of those hosts. Changing the gateway's own network access doesn't alter this path.